**I have an agent idea and zero config. What happens if I just type the bare command?**

*No link, no template name, only `/claude-api managed-agents-onboard`. Does it complain about missing input?*

With nothing after it, the command starts an interview for Claude Managed Agents, the hosted product in which Anthropic runs the agent loop:

```
/claude-api managed-agents-onboard
```

The interview opens with one open prompt asking you to describe the agent you want. From there it works in three moves: defining the agent, defining the environment it runs in, and starting a live test session (a session is one run). The end point is a session that you can actually run. If your description fits one of the quickstart templates, the interview offers that template once before continuing.